**One code path in my Java app needs a different base URL and more retries. How do I do that without building a second Anthropic client or changing the shared one?**

Call `withOptions()`, which the Anthropic Java SDK provides on any client or service. It lets you temporarily use a modified configuration while reusing the same connection and thread pools.

```java
import com.anthropic.client.AnthropicClient;
import com.anthropic.client.okhttp.AnthropicOkHttpClient;

AnthropicClient client = AnthropicOkHttpClient.fromEnv();

AnthropicClient clientWithOptions = client.withOptions(optionsBuilder -> {
    optionsBuilder.baseUrl("https://example.com");
    optionsBuilder.maxRetries(42);
});
```

Send the special requests through `clientWithOptions`. The method does not affect the object you called it on, so `client` keeps its original base URL and retry setting for the rest of the application.